At an engineering consultancy on a Claude Enterprise plan, Lucia hears two accounts of the same in-house plugin. A developer says everything in it works in Claude Code. A project manager using claude.ai chat says part of it seems to be missing.

Both reports can be accurate, because the rollout route affects which of a plugin's components load. The developer's copy came from Claude Code managed settings, and a plugin installed that way loads all of its components. The project manager's copy came through organization settings on claude.ai, where the components that load vary with the surface being used. Each surface skips what it doesn't load.

Lucia can look up each component on Anthropic's "Plugin feature support across platforms" page to see what chat users should expect. This applies to organization rollouts on Team and Enterprise plans.